A restaurant-ordering assistant company loses one chain as a client and signs another the same week. To save setup time, an engineer proposes handing the departed chain's workspace and profile to the newcomer.

With Enterprise Frontier Safeguards (EFS) on Claude Platform, that shortcut sends data to the wrong company. A linked workspace is one tied to a single customer through their user profile, and its customer can't be changed or removed. If the workspace and user profile were reused, the new chain's safety data would go to the first chain's bucket and key. The new chain needs its own user profile, approved by Anthropic, and a new workspace linked to it. In the Claude Console, that link is the option **Use this workspace exclusively for one of your customers**; in the Admin API, it is the `user_profile_id` field.